**Briefing for On-Call Engineers: Incident and Alert Tools in the Grafana Cloud Plugin for Claude**

*What it is.* The Grafana Cloud plugin in the Claude marketplace links Claude to a team's Grafana Cloud stack. Investigating incidents and acting on alerts are two of its stated purposes, alongside acting on dashboards and querying metrics, logs, traces, and profiles.

*Incident tools.* The plugin exposes its functions as named tools. Three in the listing have "incident" in their names:

- `create_incident`
- `get_incident`
- `add_activity_to_incident`

*On-call tools.* Two more concern on-call work:

- `get_current_oncall_users`
- `get_oncall_shift`

Both identifiers spell the term `oncall`, with no hyphen or underscore inside it.

*Alerting tools.* The listing includes three tools for alerting:

- `alerting_manage_rules`
- `alerting_manage_routing`
- `get_alert_group`

Rules and routing each have a tool of their own, and both names begin with `alerting_manage_`. The third name follows the `get_` pattern that much of the tool list uses.

*Reading the names.* Among these eight tools, four start with `get_`: `get_incident`, `get_current_oncall_users`, `get_oncall_shift`, and `get_alert_group`. The remaining four contain the verbs create, add, or manage. The marketplace listing gives each tool by name only, so the identifiers are the listing's whole description of the individual tools.